An admin who lifts a block on a connector may notice that the connector is still not enabled and that the members waiting on it are still waiting. That outcome is expected from the Claude API's Delete Connector Request Block endpoint (`DELETE /v1/organizations/connector_request_blocks/{directory_connector_id}`). Removing a Connector Request Block lets members ask for the directory connector again and changes nothing more. The endpoint is part of the Connectors API, in beta for Claude Enterprise organizations only, excluding those with HIPAA readiness enabled.